A marketing operations specialist is drawing up an inventory of which services each assistant in her team's stack can reach. For Adspirer, a performance marketing plugin on the Claude marketplace, she wants the tools that are named after a particular platform. The plugin's listing shows eight of them:

```
google_ads
meta_ads
tiktok_ads
linkedin_ads
amazon_ads
chatgpt_ads
google_analytics
klaviyo
```

Six carry the names of ad platforms: Google Ads, Meta, TikTok, LinkedIn, Amazon and ChatGPT Ads. The other two are `google_analytics` and `klaviyo`. She can copy these exact identifiers into her inventory as Adspirer's platform-named tools, separate from its general tools for reporting, audits and account handling.